Claude Code's `plans` folder became reachable in Claude Desktop's local Code sessions with version 6.28899.2, released on 2026-11-19, without an administrator having to list it. Claude could read the plans stored there, while writing them was tied to Plan mode. This access was an exception to the folder list that an administrator sets in the managed configuration key `allowedWorkspaceFolders`.